Tomasz, a freelance backend developer, has Claude Code posting events to a client's review service. The service keeps rejecting the calls, and its logs show an authorization header reading `Bearer` with nothing after it, even though his token variable is set in the shell.

The cause is in his HTTP hook, the Claude Code hook type that sends events as POST requests. Its `headers` field holds extra HTTP headers as key-value pairs, and values may reference environment variables as `$VAR_NAME` or `${VAR_NAME}`. Claude Code resolves only the variables named in the hook's `allowedEnvVars` list and replaces any other reference with an empty string. Tomasz had no such list, so adding it fixes the header:

```json
{
  "type": "http",
  "url": "https://hooks.example.com/pre-tool-use",
  "headers": { "Authorization": "Bearer $MY_TOKEN" },
  "allowedEnvVars": ["MY_TOKEN"]
}
```

Writing `${MY_TOKEN}` works the same way and needs the same entry.